Someone who wants to look for a home or a rental, learn about a neighborhood's real estate, or check affordability from within Claude can add a plugin built for those tasks. It comes from the plugins area of the Claude marketplace on claude.com, where its tagline reads "Search homes, rentals, neighborhoods, and affordability." The plugin is named Zillow, and its page offers a link labeled "Add to Claude."